A build engineer has two side panels from his Claude Code plugin open at once. He can't tell them apart, he has to click into one before typing, and Esc doesn't dismiss either. All three complaints are settled by optional fields on `$.ui.open`, the call a Claude Code mod uses to open a pane.

`title` sets the tab label shown when more than one pane is open. `focus` requests keyboard focus. `closeOnEscape` lets Esc close the pane. The remaining optional fields are `holdToasts`, `rows`, `columns` and `placement`.

```javascript
await $.ui.open({ id: 'logs', title: 'Logs', focus: true, closeOnEscape: true })
```

`focus`, `closeOnEscape` and `holdToasts` accept only `true`, so to turn one off he leaves it out of the object.